`/config chrome=true` behaved differently after Claude Code 2.1.285, released September 29, 2026. Instead of enabling Claude in Chrome by default, it directs the user to the /config panel. Its counterpart was not changed and still turns Claude in Chrome off when it was on:

```
/config chrome=false
```